**Telling desktop actions apart from other tool calls**

I declare `computer_toolset_20260801` next to a few custom tools on the Claude API. I've been looking for blocks whose name is "computer" and finding nothing. What should my Python filter check?

**Answer:** Check `toolset_name`. With this toolset, a block's `name` is the member tool, such as `screenshot` or `type`, while `toolset_name` carries `"computer"`. Iterate over `response.content` and keep only blocks that are `tool_use` blocks and belong to the toolset:

```python
computer_calls = []
for block in response.content:
    if block.type != "tool_use" or block.toolset_name != "computer":
        continue
    computer_calls.append(block)
```

This filter skips calls to your custom tools, so route those separately to their own handlers. It also separates desktop calls from browser use tool calls with a shared member name, such as `screenshot` or `key`.